Students write their math solutions in many different forms, and a tutor that accepts open-ended answers has to spot a correct one whatever its formatting. Rising Academies assigns that evaluation to Claude, an approach that Anthropic's customer case study calls more effective for learning than traditional multiple choice. The feature belongs to Rori, the organization's math tutor for students, which combines lesson plans written in advance with conversations generated dynamically.